Where an exemption came from affects what it includes. If your organization got its data retention exemption (the one that allows supported Covered Models, meaning Claude models that require data retention, under an existing Legacy zero data retention arrangement) by way of the Enterprise Frontier Safeguards (beta) application, one category of requests remains uncovered. Those are the requests that belong to Anthropic's Cyber Verification Program, so don't count on this exemption for them.